Signing in with Claude (beta) should be one of at least two ways to log in to any account. Some people in Claude Enterprise organizations can't sign in with Claude, and that holds even for people who originally signed up with their Claude account. A developer therefore gives every account an alternative login method.